**Glossary: web domain controls in Claude Managed Agents**

**`web_search` and `web_fetch`.** The two web tools in the agent toolset. Both execute on Anthropic's servers, outside the sandbox.

**`allowed_domains`.** A list on a web tool's entry in the toolset's `configs`. When it is set, the listed hosts are the only ones that tool can reach.

**`blocked_domains`.** The opposite list: hosts the tool can never reach. One entry carries either `allowed_domains` or `blocked_domains`, not both.

**Placement.** Both fields also exist in the Messages API, where they go on the `web_search` or `web_fetch` tool in the request. In Managed Agents they go on the agent toolset, and a list is capped at 64 domains.

**`allowed_hosts`.** An environment setting. A cloud environment whose networking is `limited` applies it to the two web tools. `unrestricted` networking and self-hosted environments place no limit on them. Per-tool lists narrow access further.

**`managed-agents-2026-04-01`.** The beta header for this feature. The feature is listed as stable on the Claude API, Claude Platform on AWS, Microsoft Foundry, and Claude Models on Google Cloud, in both its Anthropic managed and Google managed forms.

**SDK spellings.** The same fields are cased differently by language:

| Field | Java, PHP | C#, Go |
| --- | --- | --- |
| `allowed_domains` | `allowedDomains` | `AllowedDomains` |
| `blocked_domains` | `blockedDomains` | `BlockedDomains` |
| `allowed_hosts` | `allowedHosts` | `AllowedHosts` |
| `user_location` | `userLocation` | `UserLocation` |
| `max_content_tokens` | `maxContentTokens` | `MaxContentTokens` |

C# and Go also write `configs` as `Configs`.